**Q: Is there a time limit on skill recordings in Cowork? If I run over, do I lose everything?**

A recording can run for about 10 minutes, and you don't lose your work if you hit the limit. While you record a skill in Cowork in Claude for Mac, the capture bar shows that recording is in progress and counts the steps captured so far. With about a minute left, a countdown appears in that bar.

At zero, recording stops and everything captured up to that moment is sent to Claude, exactly as if you had clicked "Done." If you don't want that take sent, click "Discard" before time runs out. Recording is available on the Pro, Max, Ultra, and Team plans.